Starting a message batch, fetching it later by ID and canceling it all produce the same type, `BetaMessageBatch`, in the beta namespace of Anthropic's TypeScript SDK. Cancellation is a POST to the batch's `/cancel` path rather than a DELETE request. The methods for these three actions are `create`, `retrieve` and `cancel` on `client.beta.messages.batches`.

```ts
// POST /v1/messages/batches/{message_batch_id}/cancel
client.beta.messages.batches.cancel(messageBatchID, { ...params })

// GET /v1/messages/batches/{message_batch_id}
client.beta.messages.batches.retrieve(messageBatchID, { ...params })

// POST /v1/messages/batches
client.beta.messages.batches.create({ ...params })
```